**Naming two versions of one function**

When a sync function and its async counterpart sit next to each other in Anthropic's Python SDK (the `anthropic` package on PyPI), the sync one holds the plain name and the async one needs a name of its own. The repository's contributor guide, CLAUDE.md, settles this by adding a prefix, giving the form `async_<name>`. In `_files.py`, for instance, the twin of `to_httpx_files` is called `async_to_httpx_files`.